A small team runs a recipe-planning app whose finance lead asks one question each month: how many tokens did we consume, and what did they cost? The developer who got the task started reading about Claude Code productivity metrics and found sessions, commits and pull requests, which describe how people use a coding product.

For this question the right fit is the Usage and Cost Analytics API, which tracks an organization's token usage and costs. Anthropic's two product analytics APIs, the Claude Code Analytics API and the Claude Enterprise Analytics API, are the choice when the subject is coding productivity or adoption across Claude products.

Both Claude Console and Claude Enterprise organizations can use the Usage and Cost Analytics API. In a Claude Enterprise organization, the Analytics API key works with it. That key is an Enterprise Admin API key with the `read:analytics` scope, created in claude.ai.